The `shared` block of `lesson.json`, in Anthropic's `k12-lesson-plan-creation` skill, is a content registry that always carries the lesson's identity: `grade`, `subject`, `duration`, `standard_code` and `standard_text`. It also holds `curriculum`, `prerequisite_standard` and `smps[]` when they apply. Any other key is chosen by the author, and its value can be a string, a single block, a list of blocks, or a faceted object with parts for different audiences:

```
{teacher: …, student: …, stimulus: [blocks]}
```